**`scene` and `overrideColorScheme` before v2.1.323**

`scene` and `overrideColorScheme` are the names a Claude Code mod uses for a backdrop in the Desktop app's Code tab from v2.1.323 on. Earlier versions that have `$.theme.set` (introduced in v2.1.319) use a different shape. The mod writes `id` where `scene` would be, both in the `$.theme.set` call and in `e.props`, and moves `overrideColorScheme` inside `backdrop` under the name `colorScheme`.

```javascript
await $.theme.set({ backdrop: { id: 'night-sky', colorScheme: 'dark' } })
```